**A colleague told me Allo on the Claude marketplace is a customer support ticketing tool. Is that right?**

No, the listing presents it as a sales tool. In its own words, the Allo listing on the Claude marketplace calls Allo "an AI-powered sales communication connector that keeps your conversations and CRM in sync without switching tabs." That description is the listing's claim about the product. It has two parts: conversations and the CRM (the customer relationship management system that holds contacts and deals) stay in sync, and the user does the work from Claude instead of moving between browser tabs. The listing ties this to SMS messages, call transcripts and recordings, and CRM contacts and deals, and it invites users to make Allo "a native part of your AI workflow."